**Q: Long-time Messages API user moving to Claude Managed Agents. I've always controlled runaway cost with `max_tokens`, so I'll just keep doing that, right?**

That setting covers less than you need. `max_tokens` caps the length of one response and nothing more, so it does not put a limit on what a whole session spends. For that job, Claude Managed Agents has the session budget: a dollar cap on one session's list cost, which pauses the session with `stop_reason: budget_reached`.

The two controls do different jobs, so set each where it applies:

- Session budget: how much one Claude Managed Agents session can spend.
- `max_tokens`: how long a single response can be.

Behind both, keep a workspace spend limit as the final backstop.